Lumin, listed among the Claude marketplace's plugins, includes two tools that concern a user's account. The tool `get_lumin_user_information` accesses the user's profile. Its companion, `get_workspace_list_of_user_on_lumin`, lists the Lumin workspaces of a user. They correspond to the abilities that the listing describes as accessing user profiles and browsing workspaces.